# Troubleshooting: Archive Tunnel Certificate (Claude Admin API, beta, deprecated)

These entries cover `POST /v1/organizations/tunnels/{tunnel_id}/certificates/{certificate_id}/archive`, the Admin API call that removes a certificate from the set Anthropic trusts for an MCP (Model Context Protocol) tunnel.

## The tunnel rejects MCP traffic after a successful archive call

Check whether the archived certificate was the tunnel's last non-archived one. The endpoint allows that request instead of refusing it, and the tunnel then rejects MCP traffic for as long as it has no certificate. Adding a new certificate ends the rejection. To avoid the gap when replacing a tunnel's only certificate, add the new one before archiving the old one.

## The call returns HTTP 403

Look at `error.details.error_code` in the response body. This endpoint has one specific error code, `sandbox_egress_restricted`, which comes with HTTP status 403. Like any method, it can also return the general HTTP errors, so read the code in the body instead of relying on the status alone.

## An existing integration has trouble calling the endpoint

Confirm the two settings that existing integrations depend on: the header `anthropic-beta: mcp-tunnels-2026-05-19` and the scope `org:manage_tunnels`. That pairing continues to work during the migration window. The header value `mcp-tunnels-2026-06-22` and the scope `workspace:manage_tunnels` go with the newer `/v1/tunnels` API.

## The endpoint is no longer available

Removal is planned. `/v1/tunnels` on the Claude API supersedes this Admin API endpoint, which will be removed after the migration window. An integration that still calls the `/v1/organizations/tunnels` archive path at that point needs to move to `/v1/tunnels`.